**Manual credentials for MCP tunnel setup**

Manual credentials are the setup option for an MCP tunnel when your organization has no OIDC identity provider, or when you are testing. You supply static values yourself: the tunnel token from the Claude Console and a server certificate signed by a CA you register there. If you do have an OIDC provider, such as a Kubernetes cluster, cloud IAM or SPIFFE, choose programmatic access through Workload Identity Federation. MCP tunnels on Claude Platform, which reach private Model Context Protocol (MCP) servers, are in research preview.